A member reports that they can't finish signing in to Claude from Excel, PowerPoint, Word, or Outlook. Different messages have different causes, ranging from a blocked domain to an unsupported Bedrock connection, so the admin who manages Claude for Microsoft 365 in the Enterprise Admin Console needs the exact wording and requests a screenshot. Once the cause is corrected, the member has one more step: choose the "Try again" button or repeat the sign-in.